Moving a live conversation from Claude Fable 5.1 to Claude Fable 5.2 does not rewrite anything that was sent, so the Claude API's preserved-thinking prefix check does not treat it as an edit. Whether the new model can read the earlier `thinking` blocks is settled by a different test, the model check. Listing the same tools in another order, or adding `cache_control` markers, also leaves the compared prefix as it was. All three need no prefix fix and are classed as Tier 0.